Domain claiming is a feature of Claude Enterprise plans only. It lets admins claim every existing personal Claude account on the organization's verified domain. Affected users get an email and an in-product notification with a deadline at least 30 days away, by which they choose between bringing what they can into the Enterprise workspace and starting fresh. Where HIPAA readiness or customer-managed encryption keys (CMEK) is turned on, bringing data isn't offered; users export what they want before the deadline, without original uploaded files, and start fresh.